# Design note: one Anthropic organization or several under a BAA

**Context.** Customers with a signed Business Associate Agreement (BAA) sometimes consider adding a separate organization without zero data retention (ZDR) to reach Covered Models such as Claude Fable 5, which ZDR organizations and workspaces cannot access. The constraints below determine whether a split is needed.

**Constraint 1: the HIPAA-ready API does not cover Claude Code.** A HIPAA-ready API organization, arranged through the Anthropic account team, operates with standard retention, so applications can call Covered Models under the BAA. Claude Code on that same organization is not an Eligible Service, the term for a configuration that the BAA covers.

**Constraint 2: HIPAA readiness and ZDR are mutually exclusive on a first-party (1P) API organization.** Claude Code on a 1P API organization is an Eligible Service with ZDR enabled, though it then loses Covered Models unless Anthropic has expressly authorized them. A customer wanting HIPAA-ready API usage in production alongside ZDR for Claude Code needs separate organization IDs.

**Alternative that avoids a new organization.** On a HIPAA-ready Claude Enterprise plan, the Primary Owner can apply the HIPAA configuration to Claude Code (local mode) and Cowork (local mode), giving members Covered Models under the BAA without ZDR for Claude Code. The account team has to turn the configuration on before the Primary Owner can apply it.

**Consequence of splitting.** Once teams work across organizations whose coverage differs, the customer carries the responsibility for routing. Protected health information (PHI) may be submitted only through Eligible Services, and those services must be configured according to the Implementation Guide for HIPAA Entities.